Does a small translation agency need a cluster just to let Claude search its private glossary? Its developer has one spare virtual machine and a glossary tool already running as a Model Context Protocol (MCP) server on the internal network.

MCP tunnels on Claude Platform, in research preview on the Claude API, accept two deployment targets for the tunnel stack (cloudflared plus Anthropic's proxy): a Kubernetes cluster, or a VM that has Docker and Docker Compose. The spare machine qualifies once both are installed, and the glossary tool meets the requirement for one or more MCP servers in the private network.

The tunnel itself must also exist. The developer can create it in the Claude Console or through the API. A team installing with the Helm chart has a third option, because the chart's setup hook can create the tunnel during install.